The writing style rules of the `/draft-response` skill, in Anthropic's customer-support plugin, include a list of habits for replies to customers. Claude is to use active voice ("We'll investigate" not "This will be investigated"), with "I" for personal commitments and "we" for team commitments. Actions are assigned to specific, named people, as in "Sarah from our engineering team will...". The reply uses the customer's terminology rather than internal jargon, and long responses are broken up with headers or bullet points.